**Forking a `claude --remote-control` or `/remote-control` session**

`claude --remote-control` and `/remote-control` are the two ways of starting a Claude Code session that became forkable from the Claude app in Claude Code 2.1.273 (September 15, 2026).

```
claude --remote-control
```

The fork was requested in the Claude app, but it ran on the user's own computer, as a background session.